Your Anthropic organization in Claude Models on Google Cloud (Anthropic managed) is entered from Google's side. Go to the Claude page in the Google Cloud console and click **Open Claude Console**. Email sign-in isn't available for this organization. Google Cloud IAM decides who gets through, and of the predefined IAM roles, the one that works is `roles/claude.admin` granted on the project.